Every failure in a ski resort's guest assistant produces the same text: "Error." The developer who maintains this Claude application on Vertex AI wrote the Python lookup code that way to keep it short, and now a bad call gives Claude nothing to act on.

The fix lies in how he writes his tool functions, the Python functions that Claude can call when it needs additional data. They should provide meaningful error messages. When a call fails, Claude sees the exact error message, and it might call the function again with corrected parameters. If the weather lookup responds with "Location cannot be empty", Claude might retry with a proper location value. A retry is possible, not guaranteed, but a specific message tells Claude what to adjust. He replaces each generic "Error." with a message naming the parameter and the problem.